# Precedence among personal, project, and organization features in Claude Code

Claude Code features can be defined at three levels. Personal features apply only to you. Project features are shared with your team through the repository. Organization features come from your administrators. When the same feature exists in two places, such as a personal and a project `deploy` skill, the result depends on the type of feature.

**Features that accumulate.** CLAUDE.md files (persistent context loaded each session) and hooks (actions that run on lifecycle events) all apply, whatever their level. Two cautions follow. When CLAUDE.md instructions conflict, Claude may follow either one, so the files should be kept consistent. In addition, certain settings disable some hooks.

**Features that compete by name.** Skills are reusable instructions, subagents are isolated workers, and MCP servers are connections to external services. When two of the same kind share a name, only one applies. A version that the organization deploys through managed settings is used over any saved personally or in the project. Without a managed version, the ranking differs by feature:

| Feature | Which one Claude Code uses |
| - | - |
| Skill | Your personal skill over the project's |
| Subagent | The project's over your personal one |
| MCP server | The one you added for yourself in this project, then the project's shared one, then the one you added for all your projects |

Skills and subagents rank in opposite directions: personal wins for skills, and project wins for subagents. Plugin skills avoid the collision because each is prefixed with the plugin's name, so you can use both the plugin's skill and your own.